**Q: My background subagent's row vanished from the panel under the prompt the moment it finished. Did something break? I wanted to read what it did.**

Nothing broke; in Claude Code an immediate disappearance means success. When a background subagent finishes successfully, its row is removed right away from the subagent panel below the prompt input.

For the next 30 seconds the footer shows `/tasks to see subagents`, except in screen reader mode, where that hint isn't displayed. Within those 30 seconds, run `/tasks` and press `Enter` on the subagent to open its transcript.

A subagent that fails or that you stop behaves differently: its row stays in the panel for 30 seconds.